A plant without a Fusion connection can still get hours out of the claude-for-manufacturing plugin. An estimator reads the drawing and types its feature list by hand, and the hours step treats that entry no differently from one produced from a generated CAD model. To allow this, fields that only a model can supply are permitted to be null, while the required fields are those a person reading a print can complete. This requirement, that it be hand-authorable, is part of the geometry estimate contract.